**Q: I've written grants for years. I'm told the Claude for Nonprofits plugin covers the whole fundraising cycle and doesn't stop at drafting. True?**

True. Its "Fund your mission" skills span the full lifecycle. Claude researches donors, foundations, and companies and surfaces open grants, citing sources. Forward it an RFP (request for proposals) and it breaks down eligibility, requirements, and what competing would take. It can turn that RFP into a requirements list and a first draft built from your own material, and grant reports include sources for their figures. For relationships, it provides a brief before a funder call, a write-up and thank-you note afterward, donor updates in your voice, and a stewardship plan when you ask how to re-engage donors.